**Q: Designing tools for an MCP server. Should the create tool be bare, with separate setter tools to configure the object afterwards, or should it accept the settings directly?**

Let the creation tool accept the settings. SEP-2567 (created 2026-03-11), in its non-normative guidance on state handles for Model Context Protocol servers, prefers the first of these forms:

```text
create_context(cluster="staging")
```

```text
create_context()
set_cluster(ctx, "staging")
```

Here `ctx` is the state handle, the identifier that the creation tool returns and later tools take as an argument. The parameterized version has two advantages. It needs one round-trip where the split version needs two, and the state cannot exist half-configured, as it does in the split version between creating the context and setting its cluster.